# Briefing for an engineer joining a Claude Managed Agents project

Before you touch our agent configuration, read these four points about workflow runs. A workflow is a program that an agent writes to run many agents and merge their output, and a workflow run is one execution of it.

**The switch.** Dynamic workflows is the feature that allows an agent to write workflows and start runs. It is turned on or off through `workflows`, a setting in the agent's `multiagent` block. C# and Go code spells them `Workflows` and `Multiagent`.

**No confirmation step.** With the feature on, nothing pauses for your sign-off. The agent writes a workflow and starts the run within a single turn. If you want to read the plan beforehand, instruct the agent to describe the run and wait until you approve.

**Status and availability.** Workflow runs are in beta under the header `managed-agents-2026-04-01`. They are offered, in beta, on the Claude API, Claude Platform on AWS, and Claude Models on Google Cloud (Anthropic managed). They don't qualify for zero data retention (ZDR), with one exception: self-hosted Managed Agents under Legacy ZDR. Sessions are stateful resources, so a transcript stays until someone deletes it.

**Models.** Choose one of these IDs:

- Haiku: `claude-haiku-5-5`, `claude-haiku-4-5-20251001`
- Sonnet: `claude-sonnet-5-6`, `claude-sonnet-5-5`, `claude-sonnet-5`, `claude-sonnet-4-6`
- Opus: `claude-opus-5-6`, `claude-opus-5-5`, `claude-opus-5`, `claude-opus-4-8`, `claude-opus-4-7`, `claude-opus-4-6`, `claude-opus-4-5-20251101`
- Mythos: `claude-mythos-5-2`, `claude-mythos-5-1`, `claude-mythos-5`, `claude-mythos-preview`
- Fable: `claude-fable-5-2`, `claude-fable-5-1`, `claude-fable-5`